**Token cost in a self-hosted Claude Agent SDK deployment**

Anthropic token cost is typically the largest expense when you host the Claude Agent SDK on your own containers. It usually exceeds container infrastructure cost by an order of magnitude or more. For comparison, a minimally provisioned container runs at roughly $0.05 per hour, whereas one long agent session can consume dollars in tokens. Per-session token accounting, which the SDK's cost tracking covers, shows what each session spent.